**I assumed an API key was all my Rust client needed. A teammate says my organization-level key also needs a workspace. Is that right?**

Your teammate is right for certain keys. With the Anthropic Rust SDK (in beta), the condition has two parts: the key is a personal or service account API key, and it is scoped to the organization. When both hold, send the workspace ID with your Claude API requests in the `anthropic-workspace-id` request header.

So check what kind of key you have and how it is scoped. If it matches that description, add the header. The Rust SDK offers a per-request option for selecting the workspace.